**Trace walkthrough: three responses in one agent session**

An agent built on the Claude Messages API calls `claude-opus-5-6` with two tools. Web search is a server tool, which the API runs. `run_command` is a client tool, which the agent's own code runs. Resumable Messages, a beta feature with its own continuation steps, is off. The log records the `stop_reason` of each response.

```
1  stop_reason=tool_use     last block: tool_use (run_command)
2  stop_reason=pause_turn   last block: server_tool_use (web_search), no result
3  stop_reason=end_turn     last block: text
```

*Line 1.* The model asked for a command that only the agent can execute. A stop of this kind is always labeled `tool_use`, and `pause_turn` is never used for a tool that the developer runs. The agent ran the command and returned a `tool_result` block.

*Line 2.* The server-side sampling loop, in which the API runs server tools, used up its iterations. The default allowance is 10 for each request. The agent had nothing to execute, so it built request 3 from the earlier messages plus one `assistant` message holding the `content` of response 2, unedited. The `server_tool_use` block with no result stayed in place. No user message followed, and `tools` matched the previous request.

*Line 3.* The turn completed, and the agent used the text.

One detail would differ in a session that used the code execution tool. Had response 2 included a `container`, request 3 would also have sent that container's ID back, so that the turn kept its files.

A loop with a branch for line 1 and none for line 2 would have treated a paused turn as an answer. Every agent loop that uses server tools needs the `pause_turn` branch.